Reading `"2500"` as two thousand five hundred dollars is off by a factor of 100 when it appears in a session's spending limit in the Claude Managed Agents beta. The value is an integer string in cents, which makes it $25, and `"500"` would be $5. It is paired with the currency, `USD` only, in `{"amount": "2500", "currency": "USD"}`. That object is the `max_list_cost` of a `budget` with `"type": "limit"`, which has to be supplied on CreateSession because it cannot be added afterwards.